Anthropic's support was one thing that set it apart for Orange, a manga startup that uses Claude for translation. Rei Kuroda, Orange's VP of Studio Localization/Head of International Business, said: "The sales, support, and marketing teams were fantastic. AI companies don't usually offer so much support for startups, but the Anthropic team is unique in that regard."